**What guardrails does Claude for Legal's `privacy-legal` plugin have on citations, privilege and sending things out?**

Its README describes three. First, each citation carries a tag showing where it came from, so you can tell which ones a research tool supplied and which ones still need checking. Second, privilege markers are applied conservatively, with the stated aim that nothing is waived by accident. Third, consequential actions are gated: filing, sending and executing all wait for explicit confirmation.

These measures fit the README's broader position that `privacy-legal` produces drafts for attorney review, with a lawyer verifying the work and making the decision.